Three questions come up on each pass of a manual tool loop in the Anthropic Go SDK: did Claude stop to use a tool, which content blocks are tool calls, and what arguments do they carry? The first is settled by testing `StopReason` against `anthropic.StopReasonToolUse`, which matters because any other stop can cut a tool call off. `block.AsAny().(type)` settles the second for each `ContentBlockUnion`. For the third, `json.Unmarshal` decodes the string from `variant.JSON.Input.Raw()`.

```go
switch variant := block.AsAny().(type) {
case anthropic.ToolUseBlock:
    var in struct {
        City string `json:"city"`
    }
    if err := json.Unmarshal([]byte(variant.JSON.Input.Raw()), &in); err != nil {
        log.Fatal(err)
    }
    fmt.Println(in.City)
}
```